"How and when to use subagents in Claude Code" is an article that Anthropic published on April 7, 2026. It is a practical guide to subagents, which are isolated Claude instances with their own context windows that take on a task and return only the result. The article discusses when subagents help, how to invoke and direct them, and when the overhead of using them isn't worth it.